**Q: While merging, I moved a hard limit out of one subagent's prompt and into a tool. I take it the single-agent-loop-kit expects me to test that tool directly rather than trust the eval score?**

Yes. One of the measurement items in step 2, "Merge two subagents," of Anthropic's single-agent-loop-kit is "Prove any rule you moved." It applies when a hard limit from either of the two original prompts went into a tool. Call the tool directly with a case that must be refused, and keep that call as a unit test. This is a separate item from running the eval and comparing variants, and it is done alongside them.